Amara manages a touring band and has drafted a response to a festival that changed its fee offer two days before the signing date. She has had enough hedged advice. She wants a direct judgment on her plan, including what she would have to give up.

The Claude marketplace plugin What If the Tactician Built This, made by Lex from SigmaStudioz, offers such a review on request. Its listing says it gives "a plain-verdict review when asked to have the Tactician take a look," so Amara would ask in those terms. According to the listing, the review identifies "the one narrow path that still wins with its deliberate sacrifice named." It points to a single route that can still succeed, and it states the thing that route gives up on purpose.